Reviewing her team's release check, Fatima asks what happens on the day the checking script hangs or never launches. She wants the release stopped in that case.

The check is a Claude Code command hook, a script that runs before Claude acts, and the setting she needs is `onFailure`:

```json
{ "type": "command",
  "command": "${CLAUDE_PROJECT_DIR}/.claude/hooks/release-gate.sh",
  "args": [],
  "onFailure": "block" }
```

With `"onFailure": "block"`, Claude Code blocks the action if the script can't start or times out. The setting needs Claude Code 2.1.295 or later, so Fatima should confirm the versions her team runs.

One teammate uses Windows. Outside WSL, this bash release-gate script can't start there, so with `onFailure` set to `block`, every release that teammate attempts through Claude Code is blocked.